Knowing what a company calls its tools internally is handled by an "Internal name" column, as in this sample row:

```markdown
| Tool | Used for | Internal name |
|---|---|---|
| Salesforce | CRM | "SF" or "the CRM" |
```

That Tools & Systems table sits beside Teams and Processes tables in `memory/context/company.md`. Project knowledge is kept separately in `memory/projects/{name}.md`, which lists codename, other names and status before sections titled What It Is, Key People and Context. Both templates belong to the memory-management skill of the productivity plugin in Anthropic's anthropics/knowledge-work-plugins repository.